**How to replay a message thread after `thread_not_found`**

With message threads (Claude Messages API, beta header `message-threads-2026-08-12`), a continue request depends on a conversation that the server holds temporarily. When the API can't continue it, the request fails with a 404 and no explanation of the cause. Recovery is a replay: a new create request built from your own copy of the conversation.

1. Confirm that `error.details.error_code` is `thread_not_found`. A nonexistent model name yields a 404 too.
2. Remove `cache_control` breakpoints from earlier messages in your copy. If you place message breakpoints by hand, keep one on the last block. This holds the request within the limit of 4 breakpoints.
3. Send the full conversation, including the new messages, with `system` and any `tools`. Omit a response that stopped with `schema_enforcement_failed`.
4. Continue from the `id` of the new response.

In this Python SDK sketch, `history` is the cleaned copy, and a top-level `cache_control` handles caching:

```python
replayed = client.beta.messages.create(
    model="claude-opus-5-6",
    max_tokens=1024,
    cache_control={"type": "ephemeral"},
    system="You are a support agent for Acme. Keep replies short.",
    messages=history,
    thread={"type": "create"},
    betas=["message-threads-2026-08-12"],
)
previous_id = replayed.id
```

The SDK thread helper, which manages thread requests for you, sends this create request once by itself and drops the breakpoints of earlier turns. Its replay can still include a response that stopped with `schema_enforcement_failed`, so watch for that case.

A 404 on the continue request that directly follows a replay suggests that the API might be unable to store this conversation, for instance because it is very large. Send it without `thread`. A helper created with `unsupported_request_behavior` (TypeScript: `unsupportedRequestBehavior`) set to `continue_unthreaded` makes that switch itself; otherwise it replays on every turn.